**Can I fetch an Agent Skill's most recent version in a single request, without listing versions first?**

Yes. On the Claude Skills API without the `skills-2025-10-02` beta header, this endpoint resolves the newest version in one call:

```
GET /v1/skills/{skill_id}/versions/latest
```

The Skill also carries a pointer to that version in `latest_version_id`, whose value is a version ID like `"skver_01AbCdEfGhIjKlMnOpQrStUv"`.

Requests that still send the beta header see a different field with a different format: `latest_version`, holding an epoch-microsecond string such as `"1759178010641129"`. Code moving off the header has to rename the field and stop treating the value as a timestamp.